**Five calls that follow listener registration in Zoom Virtual Agent**

Once a web page has its event listeners registered for Zoom Virtual Agent, the next step is executing calls from a set of five: `open`, `close`, `show`, `hide` and `endChat`. The virtual-agent skill of the Zoom plugin, which a partner built for Claude to help plan, build and debug Zoom integrations, groups these together as the control calls and places them fourth in its six-step web lifecycle.